**What shows up on the stream when the spending cap hits?**

*Writing an SSE handler for Claude Managed Agents. Which events should I expect, and in what order, when a budgeted session reaches its cap?*

On `GET /v1/sessions/{id}/events/stream`, the pause arrives as a three-step sequence:

1. `session.thread_status_idle` carrying `stop_reason: budget_reached`, sent for each thread as that thread pauses.
2. `session.usage`, a snapshot of cumulative usage and tracked list cost for the session.
3. `session.status_idle` carrying `stop_reason: budget_reached`.

Treat the last one as your signal that the session is paused. The thread events are less reliable for detection: a thread whose final request crosses the cap and also completes its turn reports `end_turn` instead.